**Three ways of looking inside a contract: comparing Definely's term, structure and cross-reference tools**

The Definely plugin in the Claude marketplace lists 20 tools for contract review. Ten of them, going by their names, concern a document's terms, its structure and text, or its cross-references. The other ten cover vault search, proofing and issues, and document upload and preparation.

| Group | Number | Tools |
|---|---|---|
| Defined and undefined terms | 3 | `get_list_of_defined_terms`, `get_list_of_undefined_terms`, `find_undefined_terms_in_this_text` |
| Structure and text retrieval | 5 | `get_document_table_of_contents`, `get_containing_section`, `get_items_in_this_section`, `fetch_text_by_item_name`, `get_text_of_this_item` |
| Cross-references | 2 | `find_where_this_section_is_referenced`, `find_cross_references_in_this_section` |

Among the term tools, one is named for defined terms and two for undefined terms. Of those two, `get_list_of_undefined_terms` is named as a list, while `find_undefined_terms_in_this_text` points at a particular piece of text.

The structure group is the largest of the three. Its names refer to a table of contents, to the section that contains something, to the items within a section, and to text retrieved either by item name or for a given item.

Direction separates the two cross-reference tools. The name `find_where_this_section_is_referenced` looks for places that point to a section, and `find_cross_references_in_this_section` looks for the references that a section itself contains.